"Surely it flips back to the old name by itself?" wonders the operator of a fantasy-football commentary bot, whose rename Anthropic just declined. The bot is a live Linked billing app (Claude Platform OAuth, beta), which charges Claude API requests to the organizations of customers who link it.

Nothing reverts. A rejected change stays in effect, so customers keep seeing the new name. The status in the Claude Console reads **Not approved**, and only people on the **Test users** list can make new connections. Leagues that were already linked remain linked.

Typing the former name back in won't reopen the case, because an edit to an app that wasn't approved starts no review, and the operator can't publish it again. The route to another review is Anthropic support: https://support.claude.com/en/articles/9015913-how-to-get-support.